Wrong totals keep appearing in a greenhouse-monitoring app. Its developer pastes a season of sensor readings into the prompt, asks Claude for averages and counts, and pays for every row as input. The better fit on Claude Platform is to handle the data file through code execution, so that Claude runs code against the file rather than reading all of it in the prompt.

Anthropic measured this on a data task of 25 questions. Cost fell by 92%, the task ran faster, and 25 of 25 answers were correct instead of 7. That saving was measured with prompt caching off, so an app that already caches its prompts should not assume the same percentage. The developer moves the readings out of the prompt, routes them through code execution, and compares cost and correctness on questions with known answers.